**Token-spend traces for Claude on AWS: which product?**

*Want per-request token and latency data via OTel. AWS only. Messages API for now. Options?*

You have three, and all of them work for that job. Claude Platform on AWS, Amazon Bedrock and Amazon Bedrock (bedrock-runtime) each support OpenTelemetry (OTel) tracing for the Messages API on all Claude models. The traces go to the observability platform you already have, where you can track token spend and latency.

"For now" is where the three separate. Claude Platform on AWS is the only one that also lists Managed Agents as available for OpenTelemetry, again on all models. Both Bedrock options list the Messages API alone. If traced agent sessions are likely later, Claude Platform on AWS is the AWS option that covers them.